**Q: New to this. What exactly is a "memory store" in the Claude API, and how does my agent actually get at what's in it?**

A `memory_store` is a named container that holds agent memories, and each one is scoped to a workspace. The agent reaches it through the file system of its session. You attach the store to a session by listing it in the session's `resources[]`, and the store is then mounted as a directory. From there the agent can both read the existing contents and write to it. Memory store endpoints such as Update a Memory Store are in beta, and the API represents a store as a `BetaManagedAgentsMemoryStore` object.